"I only want the words," says the developer of a bird-watching log, who asked Claude for a species description from C# and then tried to drop the response straight into a text label.

The value that the Anthropic C# SDK returns from `client.Messages.Create` is a complete message object, and its `Content` property is a collection of blocks. Text has to be picked out block by block. `TryPickText` returns true when a block is text and hands that block back through its `out` variable, whose `Text` property holds the words:

```csharp
var message = await client.Messages.Create(parameters);

foreach (var block in message.Content)
{
    if (block.TryPickText(out var textBlock))
    {
        Console.WriteLine(textBlock.Text);
    }
}
```

Here `client` is an `AnthropicClient` and `parameters` is a `MessageCreateParams`. In the bird log, the line that prints `textBlock.Text` becomes the line that fills the label.